Reloading the page and saving again is the step to take when a Human Review error blocks an Enterprise Frontier Safeguards (beta) workspace save even though approval and organization policy both check out. A repeat of the error goes to your Anthropic account team. The path differs if Anthropic hasn't yet approved turning off Anthropic Human Review for your organization: someone has to accept the terms, or ask the account team when no terms are offered. The person who accepts them is an Organization Admin in the Claude Console.